**Is shell access to Claude stable on Microsoft Foundry?**

It is. On Microsoft Foundry, the feature that lets Claude request shell commands for an application to execute is stable. The same status holds on Amazon Bedrock and its bedrock-runtime variant, on Claude Platform on AWS, on both the Anthropic managed and Google managed forms of Claude Models on Google Cloud, and on the Claude API itself. The feature in question is the bash tool, and its current version string is `bash_20250124`.